**Counting output tokens for a tau2-bench simulation**

How many output tokens did a tau2-bench simulation produce? The answer comes from the simulation's message list in `results.json`. Keep the messages with `role == "assistant"`, ignore the rest, and sum one number from each kept message. In the tau2-bench reference file of Anthropic's eval-audit-and-sweep skill ("Picking the Right Model" workshop), that number is named as `messages[*].usage.completion_tokens`.